A 404 `not_found_error` from the Compliance API's Security posture results endpoint (`GET /v1/compliance/organizations/{organization_id}/security_posture`) says nothing about the organization's controls. In particular, it does not mean that the organization has no failed controls. The request should not be retried at once. Every 404 from this endpoint has the same body whatever its cause, and a path that does not exist returns that body too.